**Closing the sandbox escape hatch in Claude Code**

Sandboxing for Claude Code's BashTool arrived on Linux and Mac in version 2.0.24, under the name sandbox mode. The sandbox has an escape hatch called `dangerouslyDisableSandbox`. To let that escape hatch be turned off at policy level, version 2.0.30 of Claude Code introduced a dedicated sandbox setting:

```
allowUnsandboxedCommands
```